Marco tests an internal HR question-answering tool by checking whether each reply matches his reference text exactly. Almost everything fails, even replies he agrees with, because the tool words things its own way and often adds a sentence of context.

A model acting as judge handles this case. In the recorded end-to-end evaluation of the Claude Cookbook's Retrieval Augmented Generation (RAG) guide, published July 2, 2024, Claude 3.5 Sonnet judged answers from Claude 3 Haiku on substance, not wording. An answer passed with different phrasing, a different order or extra detail, on two conditions: it kept all critical information from the reference answer, and it contradicted none of it. One answer about Voyage embedding similarity was reordered and rephrased, and it was still marked `<is_correct>true</is_correct>`. These were older models, so Marco should expect different absolute scores when re-running the evaluation on current ones.